A production planner at a textile mill asks for yesterday's numbers, gets a short reply, and wonders where the full tables went and whether colleagues can already see them.

The `daily-production-report` skill in the Claude for Manufacturing plugin separates the page from the reply. The full morning report page is saved to `report-output/`. The reply is a summary of about 150 words that names the page, so the planner knows which file to open.

When the skill is run alone, as it was for this request, it never publishes. The skill has Claude end with what it calls the placement line, "save it over yesterday's". The page has been written to `report-output/` but has not been published anywhere else.